**Token intensity of chat, Claude Code, and Claude Cowork**

On Claude Enterprise, core chat is the lower-intensity surface: its token usage scales with message length and conversation history. Claude Code is higher intensity because every coding session includes system prompts, file context, tool calls, and multi-turn reasoning. Claude Cowork is also higher intensity, since agentic workflows, multi-step task execution, and Skills generate significant intermediate tokens that end users may not see. Admins should mention this in user onboarding, because people may not realize that one Cowork task or Claude Code debug session can consume many more tokens than chat.